**My handler treats any 404 from `/v1/messages` as "thread gone" and rebuilds it. Safe?**

Not quite, because a 404 can have another cause. A request naming an unknown model also returns a 404, and that isn't a thread error. Look at the error code before you rebuild anything.

With message threads (beta, Claude Messages API), a continue request that the API can't attach to the stored conversation returns a 404 where `error.details.error_code` is `"thread_not_found"`. Branch on that value rather than on the status alone. The response won't say why the thread couldn't be continued, so expiry and the other causes look alike. When the code matches, send the full conversation again in a new create request, with `system` and `tools`.